Users of an internal tool see cryptic labels like `code_review` in their command picker, and the administrator who runs the server has been keeping a separate cheat sheet explaining each one. In the Model Context Protocol (MCP), version 2026-07-28, the prompt definition, which is how a server describes one of its message templates, has room for that information.

`name` is the prompt's unique identifier. Four more fields are optional: `title` is a human-readable name for display, `description` explains the prompt in human-readable form, `icons` is an array of icons for user interfaces, and `arguments` lists the inputs that customize the prompt.

```json
{
  "name": "code_review",
  "title": "Request Code Review",
  "description": "Asks the LLM to analyze code quality and suggest improvements",
  "arguments": [
    { "name": "code", "description": "The code to review", "required": true }
  ]
}
```

With `title` and `description` filled in, the picker has readable text to show.